**Q: Python one-liner to see which API keys are live in a given Claude workspace?**

Call `client.organization.api_keys.list` from the Claude Admin API, filtering with `status="active"` and the workspace's ID:

```python
import anthropic

client = anthropic.Anthropic()

api_keys = client.organization.api_keys.list(
    limit=10, status="active", workspace_id="wrkspc_01JwQvzr7rXLA5AGx3HKfFUJ"
)

for api_key in api_keys:
    print(f"{api_key.id}: {api_key.name} ({api_key.status})")
```

Each key has an `id`, a `name`, and a `status`. The SDK fetches more pages as you iterate, with `limit` as the page size. Keys scoped to the whole organization won't appear in this result, since no `workspace_id` filter returns them; omit that argument when you need them listed.